**Q: When Claude uses a tool on my MCP server, does it read my source code to work out what the tool does?**

No. Claude can call the tools on an MCP (Model Context Protocol) server, but the code those tools run is never visible to it. Claude gets three things per tool: the name, the description, and the inputs. Using only those, it picks which tool to call and decides what value to pass for each input, such as which day and which hour.

Suppose a room-booking tool ignores equipment, and that behavior exists only in the function body. Claude has no way to learn about it. Anything Claude needs in order to choose or call the tool correctly has to appear in the name, the description, or the inputs.